Priya runs operations for a small accounting firm and already defines a memory store in Terraform. Now she wants to add a short note about formatting preferences to that store without copying the store's ID into her file by hand.

The Anthropic Terraform provider documents exactly this pattern for its `anthropic_beta_bedrock_memory` resource, a text document at a path inside a memory store. The example sets `memory_store_id` by referring to the `id` of an `anthropic_beta_bedrock_memory_store` resource, and supplies sample `content` and a `path`:

```terraform
resource "anthropic_beta_bedrock_memory" "example_beta_bedrock_memory" {
  memory_store_id = anthropic_beta_bedrock_memory_store.example_beta_bedrock_memory_store.id
  content         = "Prefers short answers, with dates in ISO 8601 format."
  path            = "/preferences/formatting.md"
}
```

Priya swaps in the name of her own store resource and keeps the reference, so the memory points at the store defined in the same configuration. These three arguments are the only required ones.